# Migration guide: moving a compacting agent onto message threads

Suppose your agent sends its full history to the Claude Messages API with threshold compaction (beta `compact-2026-01-12`), the feature that writes a summary into a `compaction` block at a token trigger. You want to adopt message threads (beta `message-threads-2026-08-12`). The combination is offered on the Claude API, Claude Platform on AWS, and Claude in Microsoft Foundry.

**1. Confirm the model.** Claude Opus 4.5, Claude Sonnet 4.5, and Claude Haiku 4.5 don't support threshold compaction, and the edit returns a 400 error on them. `claude-opus-5-6` supports it.

**2. Fix the edit's form.** Threads accept it only with `pause_after_compaction` set to `true` and no `instructions` (`trigger` is allowed):

```json
"context_management": {
  "edits": [{ "type": "compact_20260112", "pause_after_compaction": true }]
}
```

Send it on every request of the thread. Any request with a `compaction` block and no edit gets a 400 error.

**3. Audit beta headers.** Remove `task-budgets-2026-03-13` from threads that use the edit. It can put a value in the block's `encrypted_content`, and a create request with that block is served but not stored. Conversations that need task budgets stay off threads.

**4. Keep your old request path.** Sending the full conversation without `thread` is still needed in two situations:

- The block's `content` is `null`, meaning no summary. A request without `thread` is one fallback. It accepts `instructions` and preserves any running async tool call. Use it when a call is running and `stop_reason` is `"refusal"`.
- An async call's latest `tool_result` has `status: "running"` at the block. A new thread couldn't accept its later results. Send the earlier messages, then the block, with the edit. Rejoin a thread at a later block that has a summary and no running call.